**Model pricing lists Haiku rates. Does that mean the Claude API bills my reviews?**

*The pricing info for risk detection in self-hosted Claude Managed Agents sent me over to Model pricing. I took that to mean the charges land on a Claude API bill regardless of setup. Correct?*

Not quite, because two separate things are in play. Model pricing is where you find Claude Haiku 5.5's rates on the Claude API, and Claude Haiku 5.5 is the model that each risk detection review calls. Who charges you is a different question: the calls go through your server's inference provider, and that provider bills you for them. Use Model pricing as the reference for the model's Claude API rates, and use your inference provider's billing for what you are charged.